The wait tool is a second, distinct tool in a coding agent where Claude Fable 5.1 delegates to subagents. The lead agent, the model that hands out tasks, calls it to wait for a subagent's result. It complements the subagent-starting tool, which returns immediately, so starting and waiting become two separate actions. With both available, a pause happens when the lead asks for one instead of on every delegation.